**Steadybit connector: understanding past runs**

The Steadybit connector gives Claude the records of chaos experiments that have already been executed on Steadybit. Claude can review past executions step by step, read execution logs, query the metrics recorded during a run, and pull reliability advice and service risk reports. According to the connector's marketplace listing, a user can ask why an experiment failed and receive an analysis "grounded in the actual run data, not guesswork."